A production service that federates with the Claude API should get its identity settings from the deployment and keep them out of the code. Build a single container image, ship it to every environment, and have each environment supply `ANTHROPIC_IDENTITY_TOKEN_FILE`, `ANTHROPIC_WORKSPACE_ID`, `ANTHROPIC_SERVICE_ACCOUNT_ID`, `ANTHROPIC_ORGANIZATION_ID` and `ANTHROPIC_FEDERATION_RULE_ID`. The SDK resolves its credentials from these variables when the client receives no arguments. This is the zero-argument client, the pattern Anthropic recommends for Workload Identity Federation in production. An `ANTHROPIC_API_KEY` still present in the container or CI secrets would take priority over these variables.